Claude with the HealthEx connector, which supplies a user's personal health records, is designed to help people better understand and take ownership of their healthcare journey. It is not designed to provide medical advice, diagnoses, or treatment recommendations. Users should always consult their physician for medical decisions. HealthEx is available to Claude Pro, Max, and Ultra users in the United States.